Paralegals at a shipping insurer spend days paging through old court filings and contracts before they can tell a lawyer anything useful. An in-house developer tried a search box over the scanned text, but matching words still leaves someone reading each document from start to finish.

On Claude Platform, the matching resource is Anthropic's legal summarization use-case guide. It covers summarizing legal documents with Claude for two purposes: extracting key information and expediting research. Both line up with the paralegals' problem, since they need the important points pulled out and the research finished sooner.

The guide is one of Anthropic's in-depth production guides for common Claude use cases, alongside ticket routing, customer support agents, content moderation and commerce agents. The developer should follow the legal summarization guide to build a tool that gives paralegals a Claude-written summary of each filing or contract.